A blank where a **Connection ID** might be simply means that this sign-in with Claude (beta) has no sign-in connection, the lasting app-to-account link. Seeing the user's `sub` claim under **Identity** depends on something else, the `openid` scope. Sign-ins older than 28 days fall outside the view. These rules describe one tab of an OAuth app in the Claude Console, the one labeled **User events**.